Failed Slack provisioning calls at a telehealth scheduling company are counted by error label, and the chart confuses its owner. One mistake appears under different labels on different days, and some failures have no label.

The pattern comes from the Claude Tag API (beta; only for Claude Enterprise organizations), where the `error_code` depends on whether the refused request also set the channel up. If it did, a refusal over reply mode and a refusal over a restricted runner pool (a self-hosted pool that only some members may use) both carry `slack_channel_set_up_settings_refused`. If it didn't, they differ: a reply mode refusal is a `400` with no `error_code`, while a restricted pool refusal is a `400` with `runner_pool_restricted`.

The counter should tolerate a missing `error_code`. Because the setup code covers both causes, it should also log the `reply_mode` and `environment_id` values that the request sent.